**Auto mode in Claude Code 2.1.281: where the review runs and what waits for it**

Claude Code, Anthropic's agentic coding tool for the terminal and IDE, has an auto mode in which a permission classifier handles decisions that would otherwise be permission prompts. The classifier's review can run server-side or locally, and version 2.1.281 changed several rules around it.

The first change concerns which commands wait. Where the review runs server-side, read-only shell commands and sandboxed shell commands also wait for it, and they are blocked when the review flags them.

The second concerns the choice of classifier. Version 2.1.281 extended the `CLAUDE_CODE_AUTO_MODE_SERVER` environment variable so that it also applies on a direct Anthropic API connection:

```bash
CLAUDE_CODE_AUTO_MODE_SERVER=1   # opt in to the server-side classifier
CLAUDE_CODE_AUTO_MODE_SERVER=0   # opt out of it
```

Opting out has a cost, because the local classifier then counts toward usage. A related addition reached the editors: when auto mode falls back to billed classifier requests, the VS Code and JetBrains panels show a Continue/Stop prompt. It replaced a warning line that could not be answered.

The last change covers dangerous `rm` commands, which raise a prompt in auto mode and under `--dangerously-skip-permissions`. As of 2.1.281 that prompt waits 2 minutes for an answer. If none arrives, Claude Code denies the command and supplies a rewrite hint, so that an unattended session keeps going. Setting `CLAUDE_CODE_DISABLE_DANGEROUS_RM_TIMEOUT=1` turns the timeout off.